**Worked example: citing entries of a field notebook with `claude-opus-5-6`**

A biologist keeps short notebook entries and wants a summary whose claims lead back to individual entries. A custom content document suits this: `source.type` is `"content"`, and `source.content` lists one text block per entry. With the Claude API's Python SDK, the user message holds that document with citations turned on, and then the instruction.

```python
client = anthropic.Anthropic()
entries = ["These are important findings.", "Sampling resumes in spring."]

response = client.messages.create(
    model="claude-opus-5-6",
    max_tokens=1024,
    messages=[{
        "role": "user",
        "content": [
            {
                "type": "document",
                "source": {
                    "type": "content",
                    "content": [{"type": "text", "text": e} for e in entries],
                },
                "title": "Field Notebook",
                "citations": {"enabled": True},
            },
            {"type": "text", "text": "Summarize this document."},
        ],
    }],
)
```

Suppose the response includes this block:

```json
{
  "type": "text",
  "text": "important findings",
  "citations": [{
    "type": "content_block_location",
    "cited_text": "These are important findings.",
    "document_index": 0,
    "document_title": "Field Notebook",
    "start_block_index": 0,
    "end_block_index": 1
  }]
}
```

The location is expressed in block positions, with no character offsets or page numbers. Counting starts at 0 and the end is excluded, so `entries[0:1]` selects the cited entry, which is the first one.

Two strings are worth comparing. The `text` value is what the model wrote, here just "important findings". The `cited_text` value is the notebook passage behind it. They are allowed to differ, so an interface shows the first as the answer and the second as the quotation. The quotation is not counted toward output tokens.